**How to collect one session's results from Java or Rust**

An agent in a Claude Managed Agents session works in a sandbox. Whatever it writes to `/mnt/session/outputs/` can be downloaded with the Files API. These steps find those files from the Anthropic Java or Rust SDK.

**Direct the output.** Have the agent save its deliverables in `/mnt/session/outputs/`.

**Choose the namespace.** Both SDKs offer `client.files()`, the stable namespace for regular Files API calls, and `client.beta().files()`, for Files features that are in beta. Limiting a list to a single session uses `scope_id`, which works under a Managed Agents beta header. That makes it a beta feature, so the call goes through `client.beta().files()`.

**Attach the beta.** Java supplies the beta name with `.addBeta()`; Rust uses `.add_beta()`.

**Check your release.** Java's beta namespace omits `files-api-2025-04-14` starting with 2.59.0, and earlier releases send it even when you pass no beta names. Rust has omitted it since 0.1.0, its first release.

**Page through the list.** When a request carries `anthropic-beta: managed-agents-2026-04-01` and lacks `files-api-2025-04-14`, `GET /v1/files` supports two paging styles:

- Pass `next_page` back as `page`, as in the stable API.
- Use `before_id` or `after_id` with the `has_more`, `first_id` and `last_id` fields that are returned alongside `next_page`. These cursors cannot share a request with `page` or `ids[]`.

The second style is the single compatibility allowance under that header; all other shapes are the stable ones. Later Managed Agents beta versions receive the plain shape, which makes `page` and `next_page` the style that carries forward.

**Download.** Request each listed file's content with `GET /v1/files/{file_id}/content`.